**A 400 error after editing history**

Suppose an app edits its system prompt mid-conversation and then resends earlier thinking blocks through the Claude API, outside the Message Batches API, without choosing a mismatch behavior. If the target is Claude Opus 5.6, Claude Sonnet 5.6, Claude Mythos 5.1, Claude Mythos 5.2, or Claude Fable 5.2, the request is rejected with status 400. The rejection comes from the prefix check, which compares the content ahead of each thinking block with what was there originally. The setting the app left out is `prefix_mismatch_behavior`.